**Q: Is there a lint mode for hill-climb traces? No HTML, just errors.**

The full viewer has one, the `--check` flag:

```
build-report.mjs <flow> --check
```

`<flow>` stands for your hill-climb flow, which lives at `.claude/hillclimb/<flow>/`, and the script runs with `node` or `bun`. It flags the common trace-format mistakes and skips rendering the report.

In the claude-api skill's `/claude-api hillclimb` tooling, `--check` is a feature of the full viewer, `shared/evals/report/build-report.mjs` (relative to the skill's base directory). If only `build-report-lite.mjs` is on disk, inspect the format by hand: open a trace file linked from the lite report and confirm that it is a JSON list of `{role, content}` turns.